# Which request form lists environments on your platform?

The beta List Environments method (`GET /v1/environments`) has a curl form for each of three platforms. All three send `anthropic-version: 2026-10-21` and the Managed Agents beta header `anthropic-beta: managed-agents-2026-04-01`. They differ in URL and in how the caller authenticates.

**If you call the Claude API directly,** use `api.anthropic.com` and pass your API key as a bearer token:

```bash
curl https://api.anthropic.com/v1/environments \
    -H 'anthropic-version: 2026-10-21' \
    -H 'anthropic-beta: managed-agents-2026-04-01' \
    -H "Authorization: Bearer $ANTHROPIC_API_KEY"
```

**If you use Claude Platform on AWS,** the region is part of the host name, and curl signs the request with AWS credentials. The session token and the workspace ID are sent as headers:

```bash
curl https://aws-external-anthropic.$AWS_REGION.api.aws/v1/environments \
    -H 'anthropic-version: 2026-10-21' \
    -H 'anthropic-beta: managed-agents-2026-04-01' \
    --aws-sigv4 "aws:amz:$AWS_REGION:aws-external-anthropic" \
    --user "$AWS_ACCESS_KEY_ID:$AWS_SECRET_ACCESS_KEY" \
    -H "x-amz-security-token: $AWS_SESSION_TOKEN" \
    -H "anthropic-workspace-id: $ANTHROPIC_AWS_WORKSPACE_ID"
```

**If you use Google Cloud (Anthropic managed),** the project and workspace go into the URL path, and the bearer token comes from `gcloud`:

```bash
curl https://claude.googleapis.com/v1/projects/$ANTHROPIC_GOOGLE_CLOUD_PROJECT/locations/global/workspaces/$ANTHROPIC_GOOGLE_CLOUD_WORKSPACE_ID/invoke/v1/environments \
    -H 'anthropic-version: 2026-10-21' \
    -H 'anthropic-beta: managed-agents-2026-04-01' \
    -H "Authorization: Bearer $(gcloud auth application-default print-access-token)"
```

The placement of the workspace is the easiest detail to confuse. The AWS form names it in the `anthropic-workspace-id` header, the Google Cloud form names it in the path, and the direct Claude API form above does not name one.

The method itself defines `anthropic-workspace-id` as an optional string header. It is one of three optional headers, together with `anthropic-version`, also a string, and `anthropic-beta`, an array of `AnthropicBeta` values.